"Authentic, less polished" describes internal comms, where formality is Low, energy is Medium and technical depth varies. "Empathy and competence" describes customer success content, at Medium formality, Warm energy and Medium technical depth. For social media the principle is "Brevity and personality", with Low-Medium formality, High energy and Low technical depth. Tribe AI's Brand Voice plugin records these rows in the Tone-by-Context Matrix of its brand-voice-enforcement skill.